Before approving a new tool for his colleagues, Tobiah, an IT administrator at a bicycle retailer, writes down what the tool links up with. The web team wants a Claude plugin for their StoreConnect shop, and he needs to know whether it is only written guidance or whether it also reaches an outside service, and at what address.

The plugin, StoreConnect Agent Skills, does include a connection. Alongside its skills, commands and agents, it comes with a StoreConnect connector, and its Claude marketplace listing gives the address under "What's included":

```
mcp.storeconnect.com
```

Tobiah can therefore record that StoreConnect Agent Skills, a plugin for building, reviewing and operating StoreConnect storefronts and point of sale (POS), connects to `mcp.storeconnect.com` through that connector.